# SSH links in Claude Desktop

An SSH session in Claude Desktop runs Claude Code on a remote machine. An SSH link is a shareable way to point someone at such a machine: it opens Desktop's page for starting a new session on an SSH host. The link uses the address `claude://code/new`, and it becomes an SSH link when its `ssh_host` parameter names the host. Claude Desktop v2.110.0 or later is required.

Four parameters are available. `ssh_host` is mandatory, and the other three can be left out.

| Parameter | Required | What it sets |
| - | - | - |
| `ssh_host` | Yes | The host to connect to |
| `ssh_port` | No | The port |
| `ssh_folder` | No | A folder on the remote machine |
| `q` | No | Text for the prompt box |

A link that uses all four looks like this:

```text
claude://code/new?ssh_host=build.example.com&ssh_port=2222&ssh_folder=/srv/payments&q=Investigate%20the%20failed%20deploy
```

Read from left to right, it names the host `build.example.com`, port 2222 and the folder `/srv/payments`, and it prefills the prompt "Investigate the failed deploy". The shortest form of the same link keeps only the required parameter:

```text
claude://code/new?ssh_host=build.example.com
```

Nothing restricts who can compose a link of this kind, so Desktop limits its effect. Opening one does not select the SSH connection straight away. Desktop first asks the user to confirm, and it selects the connection only after that confirmation.